**I'm adding up costs from Claude's Admin Cost API in Python and get a type error about adding a str to an int. Why isn't the cost a number?**

The `amount` field in `cost_report` results may be a string, so convert it before you sum. The Claude Cookbook example checks the type, calls `float(amount)` on strings, and falls back to 0 when the conversion fails. Here `bucket` is one time bucket from the response's `data` list:

```python
bucket_cost = 0
for result in bucket["results"]:
    amount = result.get("amount", 0)
    if isinstance(amount, str):
        try:
            amount = float(amount)
        except (ValueError, TypeError):
            amount = 0
    bucket_cost += amount
```

Because of the `isinstance` check, an `amount` that is already numeric passes through unchanged, and a missing one counts as 0. The sum is in minor units, so divide it by 100 for US dollars.